**Q: Where's the setup flow for EFS once you're approved? Claude Platform. I can't find it.**

It's in the Verification Portal, Anthropic's site for applying to programs, at portal.anthropic.com. For Enterprise Frontier Safeguards (EFS), which is in beta, an approved company on Claude Platform does this:

1. Under **Programs**, open **Enterprise Frontier Safeguards**.
2. Click the setup button that appears. The label can vary, and **Finish setup** is one example.
3. Follow the prompts.

Go slowly, since your company can't reverse some of the choices on its own. Linking an organization is one of them, and selecting **Customer use** for an organization is another.